**Where Anthropic publishes its legal plugins**

Readers of "Claude for the legal industry" who want to find the legal plugins discussed in that guide can look on GitHub. Anthropic makes those plugins available there as open source. In the guide's list of resources, the location is given as the open-source legal plugins repository, while instructions for installing the plugins are among the legal tutorials on Claude.com.